A ferry operator's server screens staff requests to Claude and increments a usage counter per department for each one. Its network link is flaky, and the developer plans to hash request bodies so that a repeated delivery can never be counted twice.

Inference hooks, available only to Claude Enterprise organizations, supply a ready-made key. Anthropic retries a call to the AI security server exactly once, after a 100ms delay, and only when the connection attempt fails; once the server has responded, the exchange is never retried. The retry carries the same `webhook-id` header and the same signature. Because `webhook-id` is otherwise unique for each delivery, it works as an idempotency key, meaning a value that identifies repeats of one operation. The developer drops the hashing, keys the verdict records on `webhook-id`, and increments the counter only when that key is new.